# Comparison: three conversations in the scientific-problem-selection skill

The scientific-problem-selection skill, part of the bio-research plugin in Anthropic's `anthropics/knowledge-work-plugins` repository, scripts three kinds of conversation between Claude and a scientist: pitching an idea, troubleshooting a problem and asking a strategic question.

**What they share.** Each one starts with a request for a short version in 1-2 sentences. Claude's instructed reply is a rephrasing summary, capped at one paragraph, that demonstrates understanding. Claude then asks for a bit more detail and leads the user into the relevant modules of the framework.

**Where they differ.**

| | Pitch an Idea | Troubleshoot a Problem | Ask a Strategic Question |
|---|---|---|---|
| The summary notes | The general research area | The project context | The broader context |
| The summary highlights | The idea's kernel | The problem's core essence | The question's crux |
| Details requested | Four | Three | Two |

A user pitching an idea is asked what exactly they want to do, how they currently plan to do it, why success would be a big deal, and which major risks they see. Short answers are welcome, and so is saying where one is unsure.

For a problem, the questions cover the project's overall goal (when it has not been discussed before), what exactly went wrong, and the user's current ideas for a fix.

A strategic question prompts two requests: the setting, meaning whether a current or a future project is involved, and more detail about what the user is thinking.

The troubleshooting option carries two further instructions. Its summary also raises additional questions that seem important, and Claude must always include workarounds that might be useful, whether or not the problem has an easy fix.